**Which setup answers are per plugin and which are shared**

Playbook positions, review framework, house style and supervision model are examples of answers that each legal plugin keeps for itself. A second group describes the company and is recorded once: practice setting, company name, industry, what it sells, size, jurisdictions, regulators, risk appetite and escalation names. According to the cold-start-interview skill of the commercial-legal plugin in Anthropic's claude-for-legal repository, that second group belongs in the shared company profile, `company-profile.md`, and isn't asked again once that file exists.